**Asking one Claude Desktop session about another**

A question like "what did the API session conclude?" can be typed straight into a different session of Claude Desktop's Code tab, and Claude reads that session's activity to answer. Plain-language requests also get sessions listed, messaged, renamed, or archived, such as asking Claude to archive those whose PRs have merged. Limited to the local, SSH, and WSL sessions run by the desktop app, this capability is working across sessions.